**Coming from older PHP libraries, I expected to pass one big options array to `messages->create`. How does Anthropic's PHP SDK want its arguments?**

It uses PHP named parameters. In the Anthropic PHP SDK you write `maxTokens:`, `messages:` and `model:` directly in the call. The `messages:` value is an array of entries with `'role'` and `'content'` keys, and `model:` takes a value such as `Model::CLAUDE_OPUS_5_6` from `Anthropic\Messages\Model`.

```php
use Anthropic\Messages\Model;

$message = $client->messages->create(
    maxTokens: 1024,
    messages: [['role' => 'user', 'content' => 'Name three rivers in Spain']],
    model: Model::CLAUDE_OPUS_5_6,
);
```

For optional arguments, naming is a requirement: any parameter that has a default value must be set by name and cannot be passed by position.